**Keeping one client's problem from touching the rest**

Forty game studios use a dialogue-writing tool for their characters, and every request reaches Claude on Amazon Bedrock from the same AWS account. The tool's developer tags requests in a private spreadsheet, but Anthropic has no way to tell one studio from another.

On an Enterprise Frontier Safeguards (EFS) platform, meaning a company that offers EFS to its own end customers, the separation is structural. Each end customer using EFS gets a Bedrock project of their own inside the platform's AWS account. The platform links that project to a user profile, held in its Anthropic organization, which identifies the end customer to Anthropic. Anthropic can then isolate an issue with one studio from the others. EFS is on for each of those projects and off for the account itself.